**Q: I set `CLAUDE_CODE_MAX_RETRIES` very high for a Claude Code job that runs unattended, but it seems to give up early. Why?**

Claude Code 2.1.186 changed `CLAUDE_CODE_MAX_RETRIES` to cap at 15, so a larger value alone doesn't get you more retries. For unattended sessions, that release advised using `CLAUDE_CODE_RETRY_WATCHDOG` instead.

A later release connected the two variables. As of Claude Code 2.1.199, `CLAUDE_CODE_RETRY_WATCHDOG` raises the default retry count for non-capacity transient errors to 300 and lifts the cap of 15 on `CLAUDE_CODE_MAX_RETRIES`. For your unattended job, the watchdog variable is the one to use.